**Q: Are all refusals the same, or can I tell them apart?**

You can tell them apart by the refusal category, a value that classifies a refusal on Claude Platform. The "Refusal categories" reference page gives three pieces of information for each value: what that value covers, which models return it, and how to handle it.

Two practical points follow. Handling is described value by value, so look up the category you received before you decide what your code does next. The list of models is also given per value, so check it against the models your application calls to learn which categories you can expect from them.